**Row names in the "By project" part of a Receipts report**

The "By project" part of a report from Receipts, the Claude Code impact-report plugin, also accounts for work that has no repository. Work done outside a repo is named for its directory. Sessions that touched no files at all, such as web searches, chat tools and dashboards, show as "Research & investigation (no project)". The Receipts README says that for a lot of people this is the biggest row.